**Why a discovered tool leaves cached content valid**

A prompt cache on the Claude API depends on the prompt prefix, and editing the `tools` list changes the very front of that prefix, invalidating the whole cache. Adding material after it is a different matter. When Claude looks through a large tool library and finds something useful, the new schema is added onto the request instead of replacing one already present, so the cache holds. This append behavior belongs to tool search, the server-side tool for dynamic tool discovery.